**Can a linked customer pay for code execution?**

Not when the request uses billable code execution features. Linked billing, a Claude Platform beta, rejects that combination: the Claude API responds with `400 invalid_request_error` and includes no error code. Route those requests through your operator service account with your organization as the payer. If Anthropic has restricted your organization to billing customers only, this workaround isn't available to you.